# Recipe: a mock-interview coach with the TypeScript thread helper

**You need:** `@anthropic-ai/sdk` with message thread support. Message threads are a beta feature of the Claude Messages API that stores a conversation for a short time, so later turns send only what is new.

```typescript
import Anthropic from "@anthropic-ai/sdk";

const client = new Anthropic();

const thread = client.beta.messages.thread({
  model: "claude-opus-5-6",
  max_tokens: 16000,
  cache_control: { type: "ephemeral" },
  system: "You are an interview coach. Ask one question per turn.",
  unsupportedRequestBehavior: "continue_unthreaded",
});

await thread.send({ role: "user", content: "I'm applying for a data analyst job." });
const reply = await thread.send({ role: "user", content: "Ask me about SQL." });
```

**Mind the casing.** Fields that belong to the API, such as `max_tokens` and `cache_control`, stay in snake_case. The helper's own option, `unsupportedRequestBehavior`, is camelCase. Every turn goes out through `await thread.send(...)`.

**What `"continue_unthreaded"` buys.** The API may refuse threads, for instance for an organization with HIPAA readiness enabled. With this value set, the helper responds by sending requests without `thread`. Python spells the same option `unsupported_request_behavior`.

**Keep the cache setting steady.** The `cache_control` above is top-level, which makes it a fixed field: a different value later in the thread produces a 400 `thread_fingerprint_mismatch`. A `cache_control` attached to `system` or `tools` behaves differently, since it is sent once, on the request that creates the thread.

**When the candidate takes a break.** A thread expires 5 minutes after its last request, and the next continue request gets `thread_not_found`. That error, like `thread_already_continued` and `thread_continue_in_flight`, makes the helper resend the whole conversation from memory. It does this a single time.